**Publishing prerequisites under invoiced billing**

With invoiced billing, where Anthropic invoices your organization for API usage, three usual publishing requirements for a Linked billing app fall away. You prove no domain, the app can be published without a homepage, and the rule for redirect URIs doesn't apply. One requirement remains: client authentication must be set up before you publish. Linked billing is a beta OAuth app feature of Claude Platform, and its behavior can change during the beta.